**Q: I'm fairly new to finance and worried about presenting one number as if it were certain. How does the `creating-financial-models` skill in Anthropic's cookbooks approach risk?**

The skill sets out five risk management practices. It starts with identifying and quantifying the key risks. It uses probability-weighted scenarios, and it stress tests extreme cases. Correlation effects are to be considered as well. The last practice speaks to your worry most directly: `creating-financial-models` says to provide confidence intervals. These practices are part of the best practices listed in the skill's `SKILL.md` file in the claude-cookbooks GitHub repository.